`daily-production-report`, a Claude for Manufacturing skill, reads several inputs beyond its consolidated dataset. The production plan arrives as a planning export, and actual good and scrap output as an MES (manufacturing execution system) export, both CSV or XLSX in the M365 folder. Downtime events with reason codes come from an MES or historian CSV export. New diagnoses come from the `breakdown-diagnosis` skill. Stored day history from `morning-plant-pulse` is read only inside Chain 3, the chain that runs the report overnight. If the plant profile has no `OEE thresholds` line, defaults apply and are labelled not confirmed.